**Annotated listing: a document intake layer for Claude in Go**

A reading app accepts material in three ways: an uploaded PDF, a link to a PDF, or pasted text. Each path below produces a user message for the Claude API with the Anthropic Go SDK.

```go
func fromUpload(pdfBytes []byte) anthropic.MessageParam {
    b64 := base64.StdEncoding.EncodeToString(pdfBytes) // (1)
    return anthropic.NewUserMessage(
        anthropic.NewDocumentBlock(anthropic.Base64PDFSourceParam{Data: b64}), // (2)
        anthropic.NewTextBlock("Summarize this document"), // (3)
    )
}

func fromLink(url string) anthropic.MessageParam {
    return anthropic.NewUserMessage(
        anthropic.NewDocumentBlock(anthropic.URLPDFSourceParam{URL: url}), // (4)
        anthropic.NewTextBlock("Summarize this document"),
    )
}

func fromPaste(text string) anthropic.MessageParam {
    return anthropic.NewUserMessage(
        anthropic.NewDocumentBlock(anthropic.PlainTextSourceParam{Data: text}), // (5)
        anthropic.NewTextBlock("Summarize this document"),
    )
}
```

**(1)** An upload arrives as raw bytes. Go's standard base64 encoder turns them into the string that the base64 PDF source expects.

**(2)** `Base64PDFSourceParam` is the *source* struct, the value that tells the API where the document's content comes from, for a PDF already held in memory. Only `Data` is assigned. `MediaType` and `Type` are absent on purpose, since the SDK fills both in automatically.

**(3)** The instruction travels beside the document. Both blocks are arguments to a single `NewUserMessage` call, so Claude receives the file and the request in one message.

**(4)** When the PDF lives at a web address such as `https://...`, `URLPDFSourceParam` takes that address in its `URL` field.

**(5)** Pasted text uses `PlainTextSourceParam`, with the text itself in `Data`.

Comparing the three functions shows that the helper never changes. `NewDocumentBlock` is generic and accepts any of the source types, so the one decision per path is which struct matches the location of the content. The returned message goes into the `Messages` slice of an `anthropic.MessageNewParams`.